A brand protection manager at a retailer has found a fake login page and has two questions: how fast can such things be dealt with, and how often does automation hit something innocent? Anthropic's case study on Doppel, the social engineering defense platform, gives figures for both. Across Doppel's platform, alerts are triaged without an analyst. As of mid-November 2026, false-positive takedowns, meaning removals of things that were not actually threats, stayed under 0.1% of the alerts Doppel acted on. Among confirmed mitigations, the median time from request to mitigation was under 30 minutes. That timing is a median and counts only mitigations that were confirmed, so it does not promise a time for every request.